Purchase requests take weeks at a nonprofit that builds software for food banks. A developer there wants daily figures on how her teammates use Claude Code, assumes that reporting is a paid add-on, and begins filling out the form.

She can close it. The Claude Code Analytics API is free for Claude Console organizations on the Claude API, and her nonprofit is one. It supplies daily metrics for each user: sessions, lines of code, commits, pull requests, tool acceptance, and estimated cost by model.

The prerequisite is access, not payment. Her organization needs access to the Admin API, of which the Claude Code Analytics API is a part, and an organization admin has to create a Console Admin API key on the Admin keys page of the Claude Console. Her useful next step is a message to that admin asking for the key.